Clara Park is a software engineer on Sendbird's AI/ML team who was interviewed by Anthropic for its Claude Code case study on Delight.ai. Describing the product, she said Delight.ai deploys AI agents for companies like Mixpanel and for on-demand services across retail and travel. Those agents handle high-volume conversations about subscription changes and order support, along with the kinds of edge cases that used to be escalated to a human.